Nine Claude models can produce as many as 300k output tokens in a batch request: Claude Haiku 5.5, three Sonnet versions (5.5, 5, and 4.6), and five Opus versions (5.5, 5, 4.8, 4.7, and 4.6). Claude Sonnet 5.6, whose synchronous Messages API limit is 128K tokens, is not among them. The feature is in beta, applies to the Message Batches API, and is turned on with the header `output-300k-2026-03-24`.